**Crossing items off a museum project's task list**

The plan for a museum collections assistant lists three chores: manage containers, run the scripts that Claude Opus 4.8 writes, and pass each script's catalog requests securely to the museum's tools. The lead developer wonders which of these the team must really build.

With Anthropic-managed programmatic tool calling on Claude Platform, Anthropic handles all three: container management, code execution and secure tool call communication. The feature lets Claude write code that calls the developer's tools, and it is a managed version of sandboxed execution that is safe and secure by default. Its Python environment is opinionated, and both the environment and the instructions are optimized for Claude.

The team still defines its catalog tools and answers their calls. It needs the code execution tool at version `code_execution_20260120` or later, plus a supported platform and model; Claude Opus 4.8 is supported.